# HR, leadership and outside counsel versions compared

The `/investigation-summary` skill in Anthropic's Employment Counsel plugin (`employment-legal`, part of the claude-for-legal GitHub repository) drafts three kinds of summary from a privileged investigation memo. The last argument of the command, which follows the matter name, selects the kind.

| Audience | Argument | Depth of the draft |
|---|---|---|
| HR | `hr` | No privilege analysis |
| Leadership | `leadership` | High-level |
| Outside counsel | `outside-counsel` | Full context |

The general pattern is `/employment-legal:investigation-summary [matter name] [audience]`, which gives three concrete forms:

```
/employment-legal:investigation-summary [matter name] hr
```

```
/employment-legal:investigation-summary [matter name] leadership
```

```
/employment-legal:investigation-summary [matter name] outside-counsel
```

Outside counsel receive the most complete treatment, a briefing that carries the full context. Leadership readers get a version that remains at a high level. HR readers get a version from which privilege analysis is absent.

The HR version also carries an explicit prohibition. The skill's instructions state: "HR summaries must not include attorney mental impressions, credibility methodology, or legal exposure analysis." Those three categories of material are barred from the HR draft even when the underlying memo contains them, and that instruction is written for the HR audience by name.

Whichever version is chosen, the plugin's README describes the output as a draft for attorney review rather than a legal conclusion.